Every run shows as successful, yet the product descriptions that a furniture maker's agent should have written overnight are missing from three mornings this month. The agent runs as a scheduled deployment, a job started at set times, on the company's self-hosted Claude Managed Agents server.

The success status means less than the developer assumed. On self-hosted Claude Managed Agents, a scheduled run counts as a success as soon as its session starts. If a model call fails afterward, the run still counts as a success.

To confirm that the agent actually finished the descriptions, the developer reads the session history for each run. Since the server starts a new session per run, the three suspect mornings each have their own session to review.